"We just added a notes folder, but it's empty," says the lead developer of a bike-share maintenance scheduler. Her team has months of past sessions with Claude Fable 5 and no appetite for rereading them to extract lessons manually.

Claude Fable 5 can seed the memory itself by reviewing that history. The bootstrap prompt uses `[X]` as a placeholder for the storage location:

```text
Reflect on the previous sessions we've had together. Use subagents to identify core themes and lessons, and store them in [X]. Make sure you know to reference [X] for future use.
```

She replaces `[X]` with the name of her notes folder. The prompt asks for four things: reflect on earlier sessions, hand the search for themes and lessons to subagents (helper agents that take on delegated subtasks), save the results in the named place, and consult that place in future work.